If a cURL script that manages Amazon S3 customer-owned storage starts receiving 401 errors, fetch a fresh access token, since these tokens are short-lived. The replacement needs the `org:admin` scope and an owner with the admin role, and it travels as `authorization: Bearer $ANTHROPIC_AUTH_TOKEN`. Two more headers accompany it on each of these Admin API requests for Enterprise Frontier Safeguards (EFS, beta): `anthropic-beta: efs-2026-10-01` and `anthropic-version: 2026-10-21`.